**Q: My remote MCP server is already connected to Claude by URL. Can I test file uploads and downloads that way before I bother with the directory?**

No. File transfers, where a tool on your MCP server receives a file from Claude or returns one, need a published Connectors Directory listing with approved hosts. You get a listing by submitting your connector. Test with the connector as added from that listing, on an account that has file transfers.

A connector added by URL isn't linked to the listing, so Claude sends it no files and removes files from its tool results, with no error to your server. Remove it at claude.ai/customize/connectors/yours and add it again from the directory. Transfers use the experimental `io.modelcontextprotocol/files` extension, so expect breaking changes.